**Stopping Claude Code skills from approving their own tools across an organization**

An organization can make the tools that a skill lists face its managed rules and the ordinary permission prompt, with no pre-approval from the skill itself. Under this policy, `allowed-tools` frontmatter has no effect in personal and project skills, provided Claude Code is at v2.1.282 or newer, and it is disregarded in some additional sources as well. The policy is enabled through the managed setting named `allowManagedPermissionRulesOnly`.